**Working out where the Claude API posts traces**

The URL that receives traces from a Claude API telemetry destination, an organization's registered OpenTelemetry endpoint, comes from one of two places. A destination that has its own full traces URL gets traces posted to that address with nothing appended. A destination without one gets them at its OTLP/HTTP base URL plus the path `/v1/traces`. The full URL is `traces.endpoint_url`, which reads `null` when unset. The base URL is the top-level `endpoint_url`, and responses show it just as it was registered.